**Avoiding an off-by-one mistake when debugging async tools**

A developer who counts messages from one will inspect the wrong `tool_result` after a 400 error from the Claude Messages API. Positions in async tool error messages are zero-based, so the third message in the request is numbered 2 and its first content block is numbered 0. Put together, that location is written `messages.2.content.0`. A path of this kind opens most of these error messages and identifies the offending block or field.